**Q: How do I pull the existing fair-value adjustments out of TRES Finance, and what fields come back?**

Use the `reevaluation` GraphQL query. The tres-cost-basis skill in the TRES Finance plugin for Claude Code calls it with `limit`, `offset`, `assetClassId_In` and `ordering: "-timestamp"`. Each result includes `unitPrice`, `currency`, `isImpairment`, the asset class, and `appliedCostBasis`, which carries `totalCost`, `revaluedCostAdjustment` and `internalAccount`.

```graphql
query GetReevaluations($limit: Int, $offset: Int, $assetClassId_In: [ID]) {
  reevaluation(
    limit: $limit,
    offset: $offset,
    assetClassId_In: $assetClassId_In,
    ordering: "-timestamp"
  ) {
    totalCount
    results {
      id
      timestamp
      unitPrice
      currency
      isImpairment
      assetClass {
        id
        symbol
      }
      appliedCostBasis {
        id
        totalCost
        revaluedCostAdjustment
        internalAccount {
          id
          name
        }
      }
    }
  }
}
```